**`Sandbox unavailable:` with `bwrap not found in` or `bwrap was found on PATH at`**

Either message from `claude-science serve` on Linux means bubblewrap (`bwrap`), a sandbox dependency, isn't installed in a system folder. In version 0.1.71 and later, the Claude Science desktop app (now closed) runs bubblewrap and socat only from the system folders the message lists or from an approved copy, and doesn't search PATH. Install both for your distribution:

```bash
# Ubuntu or Debian
sudo apt-get update && sudo apt-get install -y curl bubblewrap socat
# Fedora or RHEL
sudo dnf install -y curl bubblewrap socat
# Arch
sudo pacman -S curl bubblewrap socat
```

Without administrator access, run the `claude-science sandbox approve` command that the message prints.